Copying the basic TypeScript stream loop into a Claude Managed Agents (beta) program that uses the session tool runner leaves a gap. That loop checks `event.evaluated_permission === "ask"` for `agent.tool_use` and `agent.mcp_tool_use` only, and the runner (`client.beta.sessions.events.toolRunner`) never confirms anything, so neither piece answers a paused custom tool call. Close the gap in your loop without executing the tool there, since execution stays with the runner. The fix is to extend the `ask` branch to `agent.custom_tool_use`.